**Q: A colleague mentioned an Anthropic write-up on letting non-analysts get their own data answers through Claude. What's it called, who wrote it, and where does its advice come from?**

That is "How Anthropic enables self-service data analytics with Claude", an article Anthropic published on June 3, 2026 under the Claude Code product. Its five authors are Josh Cherry, Clement Peng, Johanne Jiao, Justin Leder and Chen Chang. The piece offers best practices for other data teams working with large language models (LLMs). The authors say they developed those practices after meeting with dozens of Anthropic's top Claude Code users and after seeing many design patterns for analytics agents.